As a Claude Code plugin changes, the details in its `plugin.json` manifest need to follow. New functionality should show up in the keywords, the description should say what the plugin can actually do, and repository URLs should be kept up to date. Changes call for a version bump under semantic versioning, with version history recorded in a changelog. This advice is the "Maintenance" list among the best practices of `manifest-reference.md`, which the plugin-dev plugin includes in its plugin-structure skill.